Yusuf automates grading summaries for a tutoring company. He uploaded a folder of instructions along with a script that averages scores, and while drafting his Claude API request he left out `tools`, figuring that instructions need no tools.

That folder is a Skill, and on the Claude API a Skill requires the code execution tool. Skills run inside that tool's container, which is what allows a Skill's procedure to do real work, such as running Yusuf's averaging script in a terminal. In the Anthropic Python SDK, he adds this argument to `client.messages.create`:

```python
tools=[
    {
        "type": "code_execution_20250825",
        "name": "code_execution",
    }
]
```

The Skill itself is attached separately, as an entry in the `skills` list of the `container` argument. Yusuf's request needs both parts: the Skill entry and the code execution tool.